By the time a Claude Managed Agents client sees that a session paused at its spend cap, the final cost has already come through the stream. The pause is signaled by `session.status_idle` with `stop_reason.type` equal to `budget_reached`. The event directly ahead of it carries the cost, so a client that breaks on the idle has missed nothing as long as it handled the previous event. That preceding event is `session.usage`.